**Q: Which headers does the Claude API's List Service Accounts call take apart from auth? Is `anthropic-beta` mandatory because it's a beta endpoint?**

It's optional. The List Service Accounts endpoint, `GET /v1/organizations/service_accounts` in the Claude API's beta organization API, accepts two optional headers. `anthropic-version` is a string, and `anthropic-beta` is an array of `AnthropicBeta` values. Anthropic's example call sends `anthropic-version: 2026-10-21` and no `anthropic-beta` header at all.

Authentication is the part you can't skip. The request needs an OAuth access token with the `org:admin` scope, sent as `Authorization: Bearer` plus the token. That token comes from `ant auth login --scope org:admin` or a workload identity federation rule, and Admin API keys are not accepted.